How would Claude, running in a GitHub workflow, look up a new ticket, find earlier ones like it and learn which tags a project uses? Kenji, a student who helps run his university robotics club's repository, hit that question while setting up automatic sorting of issues.

In the issue triage example from the Claude Code Action solutions guide, Claude talks to GitHub through a script, `./scripts/gh.sh`. The prompt lists three uses:

```
Use ./scripts/gh.sh to interact with GitHub:
- `./scripts/gh.sh issue view [number]` to view the issue
- `./scripts/gh.sh search issues "query"` to find similar issues
- `./scripts/gh.sh label list` to see available labels
```

The `issue view` command matters because the prompt carries only the issue's number. The `search issues` command finds similar issues, which serves the prompt's duplicate check, and `label list` shows which labels are available. Kenji has to add `scripts/gh.sh` to his own repository, since the example requires it there.